Qonto MCP, the connection offered by the Qonto plugin in the Claude marketplace, gives Claude the ability to browse three kinds of financial records in the user's Qonto business account: transactions, statements, and bank accounts. This browsing becomes available once Qonto MCP is connected, and it is one of several capabilities named in the plugin's listing.